**I assumed Claude could look at my calendar through Spark and also move meetings around the moment I connect it. Is that how it works?**

Only partly. The Spark plugin lets Claude look up calendar events and find mutual availability with teammates. Changing the calendar is a separate matter: creating, updating, deleting and RSVPing to events, and inviting or removing attendees, all require send access. Send access is the access level that covers sending drafts and managing calendar events, and it is available only where you have enabled it in Spark Desktop > Settings > AI Agents. Until then, Claude cannot reschedule a meeting on that account.